Omar maintains a bird-song identification app and needs admin rights for ten minutes to adjust where the Claude API sends its OpenTelemetry spans, a setting called a telemetry destination. He plans to sign in to Anthropic's `ant` CLI with `--profile` as an admin. That sign-in has a lasting side effect: the named profile becomes the active profile. From then on, SDK clients and `ant` commands that do not name a profile use it, unless `ANTHROPIC_API_KEY` is set. Omar's everyday scripts could quietly run under the admin profile. The sign-in output prints the name of the profile that was active before, so he should note it. When the destination work is finished, he runs `ant profile activate` with that earlier profile's name to switch back.